**Task-tracking tools in Claude Code subagents and in-process teammates**

Claude Code's task-tracking tools are `TaskCreate`, `TaskGet`, `TaskUpdate`, and `TaskList`, along with `TodoWrite`, which takes their place when `CLAUDE_CODE_ENABLE_TASKS=0` is set. A subagent, which handles a task in its own context window, gets these tools only if the main session has them. An agent team teammate that runs in-process follows the session as well: when the session has the task-tracking tools, the teammate has them too.